Backup, startup and verification are the three stages that finish an upgrade of self-hosted Claude Managed Agents to 0.20.0, on Kubernetes or Docker Compose, after running work is stopped. The backup dumps the database and encrypts the dump with `age`. Startup brings up the new release, which migrates the database first and starts the server second. Verification is a test session in which the agent is asked to run a command. Any error from the backup command stops the sequence there until a repeat backup succeeds. A patch release, where only the third number changes, has no migration and can skip the backup.